**When Opus became the Claude Code default on five plans**

Before September 22, 2026, the model that Claude Code used by default depended on the plan: Max, Team Premium and Enterprise defaulted to Opus, while two other plans defaulted to Sonnet. Version 2.1.280, published on that date, removed the difference by moving those two from Sonnet to Opus. The plans that changed were Pro and Team Standard, so after the release all five plans had Opus as their default model.